**We want a monitoring view for our deployment of riv2025-long-horizon-coding-agent-demo. What should go on it?**

The infrastructure README in this archived Anthropic repository suggests creating custom CloudWatch dashboards and names four kinds of content for them. The first is CPU and memory utilization for ECS, which runs the agent's container. The second is throughput and IOPS for EFS, the persistent file system. Third come the custom metrics, `SessionSuccess` and `SessionDuration`. The last item is log insights queries. The README presents these dashboards as something you create, whereas the High CPU and High Memory alarms are listed as defaults of the stack.